A code-review bot uses a fixed reasoning allowance plus a beta that lets it reason between file reads. It behaved as intended on Claude Sonnet 4.6. When Sam pointed the same requests at Claude Opus 4.6, the reasoning between file reads vanished.

The two models treat the `interleaved-thinking-2025-05-14` beta differently. With extended thinking (thinking type `"enabled"` and `budget_tokens`), the beta makes Claude Sonnet 4.6 interleave, meaning think between tool calls. That use is deprecated, and adaptive thinking is the replacement. On Claude Opus 4.6 the beta has no effect at all, and only adaptive thinking interleaves.

One change serves both models: Sam moves the bot to adaptive thinking. On Claude Opus 4.6 it is the only way to get thinking between tool calls, and on Claude Sonnet 4.6 it takes the bot off a deprecated path.